**Q: On Windows, Claude Code's auto mode always stops to ask, or flat-out refuses, on wildcard deletes in Git Bash. Is that still how it works?**

That changed in Claude Code 2.1.358, released December 24, 2026. The release improved auto mode on Windows to check an `rm` in Git Bash whose target isn't written out, instead of asking you or refusing. A typical case looks like this:

```bash
cd out && rm -rf *
```

Here the `rm` names no path of its own, only a wildcard after a change of directory. From that release, auto mode ran its check on such a command. The improvement was specific to Windows and Git Bash. Run `claude --version` to see which version you have.